**Q: I'm reviewing the enterprise-search plugin before we adopt it. Which search failures does it plan for?**

Four of them. The plugin's search-strategy skill, in the GitHub repository anthropics/knowledge-work-plugins, defines fallback strategies for these cases, where a source means a connected tool such as chat, email or a wiki:

1. **Source unavailable**: Claude is told to skip it, search the remaining sources and note the gap.
2. **No results from a source**: the instruction is to try broader query terms, remove date filters and try alternate keywords.
3. **All sources return nothing**: Claude should suggest query modifications to the user.
4. **Rate limited**: the skill says to note the limitation, return results from other sources and suggest retrying later.